**Keeping comparison data intact during a modernization re-check**

Some generator and runner scripts written during development delete their own inputs or outputs when they run. For that reason Claude is instructed to read such a script first and run it only afterwards. The development cases, meaning the inputs, the outputs recorded from the legacy system and `cases.json`, have to stay exactly as they are. Both instructions open step 4 of `/code-modernization:modernize-verify`, the command in the Code Modernization plugin that independently re-checks whether modernized code behaves like the legacy.